To make its consumer terms easier for users to understand, Anthropic rearranged and simplified the text, and Claude gave some help with that effort. The reworked version took effect on April 15, 2024. In the list of key changes to the Consumer Terms of Service for that date, Anthropic called this item "Enhanced clarity".